**How an MCP client tells a server it can handle tasks**

To let a server know it supports tasks (pollable handles for deferred results), a Model Context Protocol client declares that support on the request itself. The path runs through `params`, then `_meta`, then `io.modelcontextprotocol/clientCapabilities`, then `extensions`, ending at `io.modelcontextprotocol/tasks`:

```json
"params": {"_meta": {"io.modelcontextprotocol/clientCapabilities": {"extensions": {"io.modelcontextprotocol/tasks": {}}}}}
```

This is the per-request capability declaration of the Tasks extension in SEP-2663 (created 2026-04-27), built on the form that SEP-2575, Make MCP Stateless, updated. The current MCP specification overrides SEP-2663 where the protocol has since changed.